**Q: Beginner here. All I want from a streaming Claude call in TypeScript is the words as they come. Do I really have to learn all the event types first?**

Not for plain text. The stream object in the Anthropic TypeScript SDK emits a `text` event, and `stream.on("text", ...)` hands your callback just the delta string, meaning the newly arrived piece of text:

```typescript
const stream = client.messages.stream({
  model: "claude-opus-5-6",
  max_tokens: 64000,
  messages: [{ role: "user", content: "Write a haiku about rain" }],
});

stream.on("text", (delta) => process.stdout.write(delta));
await stream.finalMessage();
```

This is simpler than the manual route, where you loop over events, keep the `content_block_delta` ones, confirm that `event.delta.type` is `text_delta`, and read `event.delta.text`. The event loop is still useful when you handle other delta types, such as `thinking_delta`.